**We just subscribed to Claude Models on Google Cloud (Anthropic managed). I assumed I'd generate a key in the Claude Console and export `ANTHROPIC_API_KEY` like always, but I can't find where to create one. What am I missing?**

Nothing is hidden: this platform has no API keys, and the Claude Console can't create any for this organization. Exporting a key from elsewhere won't help either. The platform's SDK clients, which are in beta and include `AnthropicGoogleCloud` in Python and TypeScript, ignore `ANTHROPIC_API_KEY`, `ANTHROPIC_AUTH_TOKEN` and `ANTHROPIC_BASE_URL`. They authenticate with a Google access token taken from Application Default Credentials. For local work, run `gcloud auth application-default login` and make sure that your identity holds `roles/claude.user` on the project. If you do need to override the URL, the variable for this platform is `ANTHROPIC_GOOGLE_CLOUD_BASE_URL`.